To react to chat, recording or transcription in the Zoom Video SDK for Web, an app listens for `chat-on-message`, `recording-change` or `caption-message` respectively. Screen sharing is tracked through three events, `active-share-change`, `peer-share-state-change` and `passively-stop-share`, and audio through another three, `current-audio-change`, `active-speaker` and `host-ask-unmute-audio`. The singleton hierarchy guide in the Zoom plugin registers all of them with `client.on()`.

```javascript
client.on('recording-change', (payload) => { ... });
client.on('caption-message', (payload) => { ... });
client.on('host-ask-unmute-audio', (payload) => { ... });
```